Before a team meeting, the training lead at a tour operator wants a list of the named routines her colleagues would get if they started running their CRM through Claude. She needs the exact names for a handout.

The Claude marketplace listing for the itinovo CRM plugin, which works on the travel CRM itinovo, shows skills, each a named routine for one job. They include these six:

- confirm-with-suppliers asks suppliers to confirm the services of sold trips.
- follow-up-open-quotes finds quotes still waiting for an answer.
- import-clients imports a list of clients.
- load-supplier-price-list loads a supplier's price list or contract.
- log-client-emails records client emails in a booking.
- offer-to-template turns an earlier offer into a reusable template.

She copies the names as written, in lowercase with hyphens.